**Troubleshooting: `404` from the Access Transparency transparency log**

*Symptom.* A request under `https://api.anthropic.com/v1/compliance/transparency_log/` returns `404`. These Compliance API endpoints serve the beta transparency log, the append-only record of an organization's Access Transparency events.

*Check the key first.* You get `404` when no key was sent, or when the key is neither a Compliance Access Key nor a Console Admin API key. Confirm that `x-api-key` holds your Compliance Access Key.

*Check which organization you named.* A valid key receives `404` when it has no log to read. Three cases look identical by design: the organization is outside the key's scope, the organization does not exist, or its log has not been created yet. The response will not tell you which, so review your own inputs. An organization-level key reads its own log, and any `organization_id` it sends must name that same organization. A parent-organization-level key has to name one child in `organization_id` on every request, using the `org_...` tagged ID or the UUID.

*Check the position.* A position that is not available also produces `404`. The time-dependent case is `GET /inclusion` for a newly served event. An inclusion proof, which shows that an event is in the log, becomes available only after a signed checkpoint covering that position is published. Checkpoints are published whenever the log grows, normally very shortly after the event appears, so retry after a short delay.

*Rule out disenrollment.* An organization that stopped using Access Transparency still has its log served through the same endpoints. Anthropic deletes no entries and the log never expires. Re-enabling Access Transparency continues the existing log.